AWS Marketplace for the bill, AWS IAM for deciding who has access, and SigV4 signatures for authenticating each request: this combination describes one particular route to the Claude Developer Platform. Traffic passes through AWS infrastructure, yet the operator is Anthropic rather than AWS. The name of that route is Claude Platform on AWS, which should not be mistaken for Amazon Bedrock.